`<name>Rival Inc</name>` is a dummy value in the competitor template Anthropic uses to illustrate constraining Claude with examples. It stands in for a company name and shows that a sample output need not contain full, realistic content. Other fields carry short descriptions of what belongs there, and two of them set word-count targets: 50 words for `<overview>` and 30 words for `<strategy>`. These three lines are taken from the template:

```text
<name>Rival Inc</name>
<overview>A 50-word summary.</overview>
<strategy>A 30-word strategic response.</strategy>
```